"I sent you a request in Claude yesterday," a paralegal tells Anand, the office manager at a law firm on a Team plan. Anand hasn't seen it. He has been relying on people to remind him in the hallway because he isn't sure where such items show up since the admin area was redesigned.

The answer depends on whether the firm has a Home page. In the new Organization settings layout on Claude Team and Enterprise plans, notifications and requests are behind the bell at the top of the page, and selecting the bell shows them. If the organization has Home, they are on Home instead, which appears above the menu's sections. Anand opens Organization settings and checks for Home first. If it is there, he reads the request on that page, and otherwise he selects the bell.